**Which ARNs does Bedrock want when I attach a customer's S3 bucket for Enterprise Frontier Safeguards, and at what level do I attach it?**

Attach it at the project level. Enterprise Frontier Safeguards (EFS) keeps retained prompts and responses in storage the customer controls, and on Amazon Bedrock each end customer you serve has their own project. The bucket and KMS key are saved on every such project, not on your AWS account. Three values go into the storage configuration: the key's ARN, the bucket's ARN, and the ID of the account that owns the bucket.

```bash
aws bedrock put-project-data-retention-storage \
  --project-identifier "$PROJECT_ID" \
  --model-provider anthropic \
  --storage-destination customer_managed \
  --storage-configuration "kmsKeyArn=<key ARN>,s3BucketArn=<bucket ARN>,s3BucketOwner=<bucket owner account ID>" \
  --region us-east-1
```

`PROJECT_ID` is the ID returned when you created that end customer's project.